**The git server's identity no longer matches**

Elena looks after the internal git server at a logistics company. After she rebuilds it, a colleague who has connected to that server for months reports that adding the team's plugin catalog over SSH now fails.

The catalog is a Claude Code plugin marketplace, and the wording of the clone error tells Elena which of two SSH situations she is looking at. When the host's key has changed, Claude Code reports `SSH host key has changed` and gives a hint of this form:

```shell
ssh-keygen -R <host>
```

A host that the machine has never connected to produces a different message, `SSH host key is not in your known_hosts file`, paired with an `ssh -T git@<host>` hint. Her colleague's output shows the changed-key message, so the `ssh-keygen -R <host>` hint, filled in with the server's name, is the one that applies.